**I grade on two metrics with a judge. Is a hillclimb rep's `explanation` one blob of text for both?**

No, it's an object with one string per metric. In the hillclimb state schema (v2), a `RepResult` keys `explanation` by metric id, and each value is the judge's rationale for that metric. The neighboring `perf` object is keyed by perf field id and holds numbers, while `transcript` is a `Turn[]`, an array of conversation turns. All three are optional.

```json
{
  "scores": { "tone": 9, "accuracy": 6 },
  "explanation": {
    "tone": "Friendly and concise.",
    "accuracy": "Gets the release year wrong."
  },
  "perf": { "latency_s": 4.2, "out_tokens": 310 },
  "transcript": [
    { "role": "user", "content": "Describe this album." },
    { "role": "assistant", "content": "It is a jazz record." }
  ]
}
```